# Worked example: reviewing a running rollup rule in Mode B

Suppose a TRES Finance user asks Claude to review an Active rollup rule, and the `tres-rollup-review` skill from the TRES Finance plugin for Claude Code handles it in Mode B, its standalone review mode. The rule narrows its matches with a `methodId`.

First comes Check 1, the exact-impact count from the `subTransactionRollupRulePreview` query. It returns a very small number. The skill warns against reading that as uselessness, because sub-transactions the rule has already rolled up are excluded from Check 1. Claude is told to count the rule's output too:

```graphql
subTransaction(type_In: ["rollup","rollup_fee"], typeId: "<rule_id>") { totalCount }
```

With both figures in hand, the report reads "currently matches N new sub-txs; has already produced M rollups". The interpretation depends on the pair. If M is substantial, the rule has been working. Only when M is close to nothing and N is also close to nothing does the skill regard the rule as ineffective. Should the `methodId` turn out to no longer match new transactions, the finding says the filter looks stale and cites the produced-versus-current numbers instead of the word "useless".

Any comparison with other rules stays among Active and Pending ones. An older DISABLED version of this rule is superseded, so Claude does not query it, compare with it or flag it.

The write-up is one findings block for the rule, a flat bullet list in which each bullet has concrete evidence. Checks that found nothing are omitted, but the impact line always appears. Had this been a candidate in Mode A, the pre-create gate, the result would have been one line back to `tres-rollup-rules`: `<#> <name>: PASS (<subtx>/<tx> sub-txs)`, `DROP — <reason>` or `FIX — <change>`, with any overlap notes.